**Q: Is it a bug that the Claude API response following my `tool_result` has no thinking block? Thinking is definitely enabled.**

That's expected when interleaved thinking isn't enabled. Once tool results have been passed back, Claude answers with text only and does no additional thinking until the next `user` message arrives. You'll see reasoning before the tool request, plain text after the result, and a fresh thinking block when the user speaks again.

Interleaved thinking is the exception. It lets Claude think between tool calls, including after results come in. Requests that use adaptive thinking, where Claude sets its own thinking allocation, get it automatically. With manual extended thinking, whether it's supported depends on the model.